**Recognizing the same model group across organizations**

To match a model family reliably in List Organization Rate Limits results from the Claude API (`GET /v1/organizations/rate_limits`), you need a value that is permanent and shared by all organizations. A label such as `Claude Sonnet 4.x` doesn't qualify, because `group.display_name` exists only for display and can be changed. The permanent value is the opaque identifier in `group.id`, which looks like `rlg_01VPTCmyiu5ZLsWkcxYG2pY8`.